The `type` field is the one structural difference between Claude Platform's two Access Transparency activities, `anthropic_access` (a human view) and `cmek_preserve` (content preservation). A parser built for the first handles the second. In the sample preservation event below, `transparency_log_leaf_index` is the event's position in the organization's transparency log (beta) and appears only when the event has a leaf.

```json
{
  "id": "activity_01AbCdEfGhJkMnPqRsTuVwXy",
  "type": "cmek_preserve",
  "created_at": "2026-07-02T09:41:53.204118Z",
  "accessed_at": "2026-07-02T09:41:50.118764Z",
  "organization_id": "org_0123456789abcdefghijklmn",
  "actor": { "type": "anthropic_actor", "email_address": null },
  "resource_details": { "type": "message", "id": "msg_0ExampleExampleExample" },
  "accessor_department": "Safeguards",
  "reason_code": "policy_violation_investigation",
  "organization_uuid": "00000000-1111-2222-3333-444444444444",
  "transparency_log_leaf_index": 57
}
```